**`ActionTemplate` interface**

`ActionTemplate` is the TypeScript interface in the Claude Agent SDK email-agent demo that defines a reusable action pattern. It requires `id`, `name`, `description` and `parameterSchema`; `icon`, an emoji or icon, is optional. `parameterSchema` is a JSON Schema of type `"object"`. Each property needs a `type` and a `description` and may add `enum` or `default`. The `required` array is optional.

```typescript
export interface ActionTemplate {
  id: string;
  name: string;
  description: string;
  icon?: string;
  parameterSchema: {
    type: "object";
    properties: Record<string, {
      type: string;
      description: string;
      enum?: string[];
      default?: any;
    }>;
    required?: string[];
  };
}
```